What fast mode changes on Claude Platform is the rate of output: up to 2.5 times more output tokens per second. Two conditions apply. The feature works with supported models only, and it is billed at premium pricing. The figure of 2.5 is an upper bound on the gain in output tokens per second, as the words "up to" indicate.